**Troubleshooting: the request works, but the price is unknown**

*Symptom.* A Python developer calls Claude Opus 4.6 through Amazon Bedrock's `bedrock-runtime` endpoint, the one that serves the `InvokeModel` and `Converse` APIs. The call below succeeds, and the developer's manager now wants a reference for what such calls cost.

```python
from anthropic import AnthropicBedrock

client = AnthropicBedrock(aws_region="us-west-2")

message = client.messages.create(
    model="us.anthropic.claude-opus-4-6-v1",
    max_tokens=256,
    messages=[{"role": "user", "content": "Hello, world"}],
)
```

*Cause.* The developer searched only one company's material. Both AWS and Anthropic document pricing for Claude on Bedrock, and AWS does so in two places.

*Fix.* Consult these references:

1. Open https://aws.amazon.com/bedrock/pricing/. This is the Amazon Bedrock pricing page, which AWS offers as the pricing reference for anyone invoking Claude over `bedrock-runtime`.
2. Read the Bedrock pricing guide, which is part of the Bedrock user guide and serves as AWS's pricing documentation. Its address is https://docs.aws.amazon.com/bedrock/latest/userguide/bedrock-pricing.html.
3. For Anthropic's pricing details, look in Anthropic's documentation under the title "Cloud platform pricing".

*A separate problem with this code.* If the same request begins returning a 400 error after a reinstall, check the SDK version. The latest SDK sends API version `2026-10-21` by default, and on Bedrock the `bedrock-runtime` models numbered 4.6 or lower don't support it. The last major Python version before that default installs with `pip install -U "anthropic[bedrock]<2"`, and the version in use should be pinned so that a later install doesn't upgrade it.